A long job that received its Claude API OAuth token through an environment variable can outlast that token, which has a short life and gets no automatic renewal in this setup. The script has to fetch the credential again ahead of expiry. Calling `ant auth print-credentials` in the `ant` CLI another time is enough, as that command performs the refresh itself whenever one is due.